Tiny city labels matter to a weather-graphics tool, so its team moved to a high-resolution-tier Claude model. Yet 1920×1080 maps still leave the upload step at 1456×819, because the sizing code is called without limits.

That code is Anthropic's reference Python function `resized_size`. It returns the `(width, height)` Claude resizes an image to before padding, or the input unchanged when the image already fits. Its defaults, `max_edge=1568` and `max_tokens=1568`, describe the standard resolution tier. Check the model's tier first, and pass `max_edge=2576, max_tokens=4784` for the high-resolution tier.

```python
import math

def count_image_tokens(width, height):
    return math.ceil(width / 28) * math.ceil(height / 28)

def resized_size(width, height, max_edge=1568, max_tokens=1568):
    def fits(w, h):
        return (
            math.ceil(w / 28) * 28 <= max_edge
            and math.ceil(h / 28) * 28 <= max_edge
            and count_image_tokens(w, h) <= max_tokens
        )

    if fits(width, height):
        return (width, height)
    if height > width:
        resized_h, resized_w = resized_size(height, width, max_edge, max_tokens)
        return (resized_w, resized_h)

    aspect_ratio = width / height
    lo, hi = 1, width
    while lo + 1 < hi:
        mid = (lo + hi) // 2
        if fits(mid, max(round(mid / aspect_ratio), 1)):
            lo = mid
        else:
            hi = mid
    return (lo, max(round(lo / aspect_ratio), 1))

print(resized_size(1920, 1080))  # (1456, 819)
print(resized_size(1920, 1080, max_edge=2576, max_tokens=4784))  # (1920, 1080)
```